Workload Identity Federation, abbreviated WIF, provides non-interactive authentication on Claude Platform. It serves workloads such as CI, servers and containers. For the `ant` CLI, it is the option to use in those environments in place of `ant auth login`, the browser-based OAuth sign-in intended for local development and scripting on a developer's own machine. Federation is among the credential sources that `ant auth status` can report as selected.